**My Claude agent only makes a few calls per task. Which loop change is likely to cut the typical wait most?**

Prefetch did, in the test from the Claude latency optimization cookbook (November 2, 2026). That test compared two loop changes, prefetch and bigger pages, and most of the p50 (median) speed gain across models came from prefetch.

Prefetch works by saving the agent's first lookup. On Opus 5.5 at low effort with fast mode, it cut p50 task time by about half a second, from 2.9s to 2.4s. When a task takes only a few calls, one lookup is a large share of the total wait. The trade-off in the same test was a later first token: p90 went from 0.65s to 0.92s on that setting.